An install of the Claude Enterprise MCP tunnel stack is one deployment of that stack in a cluster or on a host. A typical install has three parts: `tunnel-client` (the tunnel client), `mcp-proxy` (the proxy) and `setup` (the setup component). Together they connect private Model Context Protocol (MCP) servers to claude.ai. The stack can be deployed with Helm on Kubernetes or with Docker Compose on a Linux host.